The top of a PHP file that defines a schema class with constraints for Claude's structured outputs (answers that fit a JSON schema) has one `use` line per role. The class implements an interface, pulls in a trait, and marks properties with an attribute. In the Claude PHP SDK these are `Anthropic\Lib\Contracts\StructuredOutputModel`, `Anthropic\Lib\Concerns\StructuredOutputModelTrait` and `Anthropic\Lib\Attributes\Constrained`, respectively.

```php
use Anthropic\Lib\Attributes\Constrained;
use Anthropic\Lib\Concerns\StructuredOutputModelTrait;
use Anthropic\Lib\Contracts\StructuredOutputModel;

class Room implements StructuredOutputModel
{
    use StructuredOutputModelTrait;

    #[Constrained(description: 'Number of seats')]
    public int $seats;
}
```